About 15 seconds of a user's time, by the QuickDesign skill's estimate, is enough to get the number that makes adding a brand to Spy Brands most dependable. The user visits https://www.facebook.com/ads/library/, types the brand into the search field, clicks through to its ad library page and copies whatever follows `view_all_page_id=` in the address. Claude then passes that value to `quickdesign spy add <numeric-id>`. The skill ranks asking the user for this Meta Ad Library page ID as its most reliable fallback.